**Q: I checked my logs, and nearly every turn of my Claude Fable 5.2 agent is far shorter than 16,384 tokens. Surely a `max_tokens` of 16,384 is plenty?**

Typical turn length is the wrong thing to size against. The `max_tokens` parameter caps each response, and in an agent attempt one turn that runs past it ends the whole attempt. Anthropic saw this on its internal repository tasks: almost every turn finished far below 16,384 tokens, and under a higher cap only 1.7% of Claude Fable 5.2's turns passed that length. With the cap set at 16,384, though, it ended 85% of the model's attempts. At 64,000, that share fell to 2%. A higher cap buys room for the rare long turn, so set 64,000 for agentic work.